**Case study: the mom-selfie segment and QuickDesign's approval pause**

The skill in the QuickDesign plugin for Claude Code cites a production incident to justify one of its rules. The pipeline had two steps: a banana edit (an image edit made with Nano Banana) and Seedance reference-to-video, or R2V, which used the edited image as its reference.

*What went wrong.* The segment was a mom-selfie hook. The edit came out in third-person framing, with the mom holding a phone and the viewer watching her from outside. The user had wanted a true selfie point of view, in which the camera is the phone and the mom looks directly at the viewer. No approval step stopped the chain, so the edit went straight to Seedance and about 360 credits were spent on the wrong framing.

*The cost gap.* According to the skill, a banana edit costs roughly 12-48 credits and finishes in 30-60 seconds. Seedance R2V runs to roughly 400-600 credits and 3-5 minutes. A wrong edit caught early costs only its own price, and the skill says one that passes through Seedance costs 50× more. It calls the 30-second pause cheap insurance.

*The rule.* Gate 2 tells Claude to generate the edit, stop, display it, wait for an explicit response and run Seedance only afterwards. The image comes with one short caption describing what Claude sees, for example "mom standing center, phone in selfie pose, mural behind". The caption lets the user check the match with their intent without working out Claude's interpretation.

*When the pause can be dropped.* The skill allows it in two situations only. Either the user has just seen a generated reference in the same turn and said "yapalım" or "go", or the user has explicitly said during the session "auto-proceed without showing me references".